A cron job on a library's catalog-assistant server uses curl to save Claude usage per API key, and the file holds only the first batch of rows. The response from the beta Usage and Cost Analytics API says `has_more` is true and supplies a cursor in `next_page`.

The job should resend the same request, with all parameters identical, plus `page=<next_page>`, and keep going while `has_more` is true:

```bash
curl --globoff \
  "https://api.anthropic.com/v1/organizations/analytics/usage?starting_at=2026-09-01T00:00:00Z&ending_at=2026-09-15T00:00:00Z&group_by[]=api_key_id&page=$NEXT_PAGE" \
  -H "x-api-key: $ANTHROPIC_API_KEY" \
  -H "anthropic-beta: analytics-usage-cost-2026-08-24"
```

The key here is an Admin API key for a Console organization. Paging `/v1/organizations/analytics/cost` works the same way. If any page returns HTTP 410, a data refresh has expired the cursor, and the job drops its partial file and begins again at the first page, without `page`.